**Why a chained command may not trigger a plugin suggestion**

Claude runs `cd infra && terraform plan` in a Claude Code session, yet a plugin tied to the `terraform` command isn't suggested from it. The reason is that only the leading command of a compound line counts, so the recorded name is `cd`. Leading environment variable assignments and `sudo` are skipped, which means `sudo terraform plan` records `terraform`. One name is kept per shell command, and it's compared with the entries in the `cli` signal of the plugin's `relevance.signals` block in `marketplace.json`.